To debug his agent, Oluwaseun added print statements around each tool by hand, and he keeps forgetting one. He wants a single place that sees every tool call, both on the way in and on the way out.

SDK hooks do this, and the Multi-Agent Research System, the Python `research-agent` demo in the `anthropics/claude-agent-sdk-demos` repository, uses them for its tracking. A hook is a function that intercepts a tool call. The demo illustrates the setup with this pattern:

```python
hooks = Hooks(
    pre_tool_use=[tracker.pre_tool_use_hook],
    post_tool_use=[tracker.post_tool_use_hook]
)
```

The list given as `pre_tool_use` holds the hook that intercepts a call before execution, and `post_tool_use` holds the hook for after execution. Both come from one `tracker` object. The demo's tracking records the agent, tool name, timestamp, parameters and results for all tool calls.